Four things landed in a claude.ai project used by a boatyard's estimating team in one afternoon, and the developer wants to predict which ones his screening server will see.

The boatyard has file checks, in beta for Claude Enterprise, which let its AI security server allow or deny covered uploads. In projects:

- A document that an estimator saved is covered.
- A document that Claude Code or Cowork wrote on a member's computer, while signed in with that member's account, is covered.
- A spreadsheet that Claude saved to the project from the environment where it runs code is covered.
- A project document that Claude wrote in that code environment is not included.

He should also confirm which version of projects the team uses, because the new version of projects isn't checked, or isn't always checked.